**Q: I assume the Binder Gauntlet authors independently confirmed each reference protein's "marketed" or "discontinued" status before publishing the developability panel?**

A: No. The status column in the Binder Gauntlet back-tests page (`binder-gauntlet/backtests.md`) is public record taken from labels and company statements. It is given so the table can be read, and it was not re-verified for that page. The page also notes a limit on the failures in its 24-protein panel. Failures rarely publish sequences, and the failures and safety cases that could be included failed for reasons no sequence descriptor measures. The reasons it names are pre-existing antibodies to a single-chain Fv framework and an intravitreal route, efficacy, and portfolio decisions.